A doctoral student in microbiology studies bacteria that no longer respond to standard drugs. She already uses Claude and wonders whether it can draw on a specialised biology model to suggest new treatments and vaccine leads.

EDEN by Basecamp Research is a connector in the Claude marketplace built for that purpose. It helps design antibiotics and prioritise vaccine targets against drug-resistant pathogens. The work is done with EDEN, Basecamp Research's biological foundation model, and the connector is what gives Claude access to it. The student would add it from its marketplace page with the "Add to Claude" button.

One condition applies to everything she does with it: the EDEN connector is for research use only.